Museum curators stopped receiving their weekly exhibit-loan digest, and nobody got a warning. The only recent change was that the IT group wired its own authorization service into the museum's self-hosted Claude Managed Agents server to decide who may do what, replacing the built-in roles.

That change explains the silence. On self-hosted Claude Managed Agents, scheduled deployments (agents that the server runs at set times) aren't available once your own authorization service replaces the built-in roles. Existing ones simply stop running, and the server raises no alert about it.

The fix is to move the timing outside the server. The IT group sets up a scheduler such as cron and has it start each session for the digest agent on the weekly schedule. Any team planning the same authorization switch should arrange this before making it.